Empty `thinking_delta` events are one of the ways that the Claude API holds a stream open while Claude thinks. A `thinking_delta` normally delivers a thinking block's text, but during reasoning the API sends events with no text in them. A client or proxy that waits for text can time out in that period. There are two fixes: restart the timer whenever any event arrives, or set a longer timeout.